A delivery cyclist is looking for a new flat and rarely sits at a keyboard. On a break he would rather say what he needs aloud, then narrow things down when the first results are too broad.

Connecting idealista, a service for finding properties to buy or rent, to Claude supports this way of searching. The idealista listing in the Claude marketplace says users can ask Claude for properties by voice or by text. It also says a search can be refined by telling Claude specific requirements. He could begin by speaking a general request for flats to rent in Lisbon, then add that he needs a lift and state his monthly limit. Both the first request and the refinement happen in the conversation with Claude, and both depend on idealista being connected first.